A bike-share operator's dispatch agent handles the stop reasons its developer knew about and lets everything else fall through to "run whatever calls are present." One morning an unfamiliar value appears in the logs: `schema_enforcement_failed`, with two van assignments in the same response.

This is a rare Claude API stop reason tied to strict tool use, where `strict: true` makes tool inputs follow a JSON Schema. On models later than Claude 5.5, such as `claude-opus-5-6`, it can follow a call that doesn't match its schema or that names a client tool missing from the request. The correct handling is to discard the whole response and execute none of its tool calls, including any that look complete. The fall-through branch should be reversed: strict guarantees apply when the stop reason is `tool_use`, so vans are dispatched only in that case.